**Q: I've built plenty of APIs but I'm new to MCP servers. What does a sensible iteration cycle look like?**

Build it around the MCP Inspector, the browser-based tool that comes with the Python MCP SDK and starts with `mcp dev mcp_server.py`. The loop has four parts:

- Change your MCP server code.
- Try individual tools with a variety of inputs.
- Verify that tools interact as expected, for example by editing a document with one tool and reading it back with another.
- Debug whatever breaks, without setting up a full application.

Activate your project's Python environment before launching it. The command now opens version 2 of the inspector, so you also need Node.js 22.19 or later.